**Side-by-side comparison: message batch and file permissions**

Message batches and files follow nearly the same permission pattern on Claude Models on Google Cloud (Anthropic managed), where each route needs one Google Cloud IAM permission. In the table, Admin, User, and Viewer stand for the predefined roles `roles/claude.admin`, `roles/claude.user`, and `roles/claude.viewer`.

| Verb | Message batch routes | File routes | Roles |
| --- | --- | --- | --- |
| `create` | `POST /v1/messages/batches` | `POST /v1/files` | Admin, User |
| `get` | `GET /v1/messages/batches/{message_batch_id}` and `GET /v1/messages/batches/{message_batch_id}/results` | `GET /v1/files/{file_id}` and `GET /v1/files/{file_id}/content` | Admin, User, Viewer |
| `list` | `GET /v1/messages/batches` | `GET /v1/files` | Admin, User, Viewer |
| `delete` | `DELETE /v1/messages/batches/{message_batch_id}` | `DELETE /v1/files/{file_id}` | Admin, User |
| `cancel` | `POST /v1/messages/batches/{message_batch_id}/cancel` | Not applicable | Admin, User |

The permission name joins the resource prefix to the verb. The prefix is `messageBatches` for batches and `files` for files, which gives names such as `messageBatches.list` and `files.list`.

**What the two share.** In each family, `get` spans two routes: one for metadata and one for the data. `messageBatches.get` allows reading a batch's metadata and downloading its results, and `files.get` allows reading a file's metadata and downloading its content. An identity with only `roles/claude.viewer` can therefore retrieve batch results and file content. Writing is limited to the two larger roles in both families, so `messageBatches.create`, `messageBatches.delete`, `files.create`, and `files.delete` are absent from Viewer.

**Where they differ.** Batches have a fifth permission, `messageBatches.cancel`, which is separate from `messageBatches.delete`. It also belongs only to Admin and User. Files have four permissions and no cancel operation among them.